When a university's IT office first brought Claude into Slack, it covered only the library's workspace. Months later the admissions office and the alumni office both want it, and Hana, the Slack admin, needs to widen the rollout.

The Claude app in Slack can be deployed org-wide or to specific workspaces, and an installation can be extended to more workspaces later. Hana opens the Slack management workspace and goes to **Integrations > Installed apps > Add to more workspaces**. There she turns on each workspace that should have the app, in this case admissions and alumni. The work happens in Slack, and the choice is made workspace by workspace. To have Claude answer in a workspace, the university sets up Claude Tag, which is available on Team and Enterprise plans.